**What outcome does Attention promise from its Claude connector?**

Attention's listing in the Claude marketplace puts it this way: "Turn every customer conversation into structured data, coaching opportunities, and closed deals without leaving Claude." That names three results from customer conversations: structured data, chances to coach, and deals that close. It also says the work happens inside Claude. This is the listing's own claim for the connector. The capabilities it describes alongside that promise include querying call transcripts across a team, reviewing scorecards and analyzing deal health through natural language.